Plumbing vacancies are showing up tagged as nursing roles on a job board. The developer sent thousands of postings to Claude's Message Batches API, which processes Messages requests asynchronously, and paired the first result with the first posting, the second with the second, and so on.

Result order in a Message Batch is not guaranteed, so position cannot serve as the link. Every request carries a `custom_id`, which must be unique within the batch, and results should be matched to requests through it. A meaningful value, such as the posting's own ID, makes the match easy. In the Python SDK:

```python
import anthropic
from anthropic.types.message_create_params import MessageCreateParamsNonStreaming
from anthropic.types.messages.batch_create_params import Request

client = anthropic.Anthropic()

postings = {
    "job-4411": "Experienced plumber wanted for residential repairs.",
    "job-4412": "Night-shift nurse for a surgical ward.",
}

message_batch = client.messages.batches.create(
    requests=[
        Request(
            custom_id=job_id,
            params=MessageCreateParamsNonStreaming(
                model="claude-opus-5-6",
                max_tokens=1024,
                messages=[{"role": "user", "content": f"Name the job category: {text}"}],
            ),
        )
        for job_id, text in postings.items()
    ]
)
```